**Questions and Answers on Vanta's Use of Claude**

These answers draw on the Claude customer case study of Vanta, a trust management platform that uses Claude to generate remediation instructions, meaning fixes for failed compliance tests.

**How did customers respond to the remediation instructions?**
The case study treats them as a competitive differentiator. It reports customers calling them “the bees knees”. One customer said, “Vanta’s remediation instructions are significantly more intuitive, so it’s a no-brainer to choose them as the market leader,” and another chose Vanta over competitors because the generated instructions are a huge timesaver.

**Did Vanta's own engineers use Claude?**
Yes. Vanta reported better developer productivity from Claude 3.7 Sonnet used with Cursor. Iccha Sethi, VP of Engineering at Vanta, said the team had been skeptical of code generation tools after trying alternatives, and that Claude 3.7 Sonnet's high-quality code built the engineers' trust in AI coding tools.

**What had Vanta built with the Model Context Protocol (MCP)?**
It had deployed an internal prototype that gives instant answers to questions about failing controls and remediation steps. A public MCP server was still being developed at the time of the case study, with the purpose of extending those capabilities.

**Where did Vanta want to take MCP next?**
Sethi said the company was exploring consumer-facing APIs and existing developer tools as places to expand the integration, and added, “We envision workflows where agentic coding tools could automatically fetch remediation instructions or highlight compliance issues needing attention.” Sethi described generative AI in compliance and security as a shift-left approach, one in which compliance merges with security and becomes real-time and proactive.